Each release needs its own authorizer setting when a self-hosted Claude Managed Agents deployment with a custom authorization service upgrades to 0.20.0:

| Release | Setting it needs |
| --- | --- |
| Old release | `auth.server/authorizer@v1` |
| 0.20.0 | `auth.server/authorizer@v2` |

The old release accepts nothing but the first value, and that value prevents 0.20.0 from starting. Change it only in the settings of the new release, which on Kubernetes means `server.config`.